Sharing with everyone in your organization is an option for Claude artifacts on the Team and Enterprise plans. An artifact is work Claude builds beside the chat, such as a doc or deck, with its own page and link. Once you share one organization-wide, anyone in the organization can open it, including coworkers you never sent the link to. Look over what the artifact contains before you choose this setting. If the work is meant for only a few people, share it with those people alone.